# How to place the host's keys when setting up openshell-policy

The openshell-policy reference in anthropics/claude-quickstarts runs Claude Managed Agents sessions' tools in NVIDIA OpenShell sandboxes, managed by an OpenShell gateway on a sandbox host. Its design assigns each secret a holder and a place it must never reach.

**1. Leave the ceiling signing key with the policy owner.** A ceiling is the signed file that sets the most network access a profile, or kind of agent, may ever hold, and this key can change it. It stays off every machine that runs agents.

**2. Generate the gateway's certificate material.**

```
make pki
```

This writes the gateway client certificate under `state/openshell/pki`, readable by its owner only.

**3. Move the CA key off the host.** Nothing needs it after `make pki`. The gateway's CA key and JWT signing key, both in `state/openshell/pki`, can mint client certificates and forge a sandbox's identity, which means forging its log stream and its proposals. No sandbox gets either key.

**4. Know who uses the client certificate.** It can approve rules, create sandboxes and read sandbox logs. The dispatcher uses it through the `openshell` CLI, and the reviewer service uses it too. So does the audit collector, `agentpolicy collect-audit`, which follows each worker sandbox's stream, keeps allowed decisions that the sandbox's policy explains as evidence of use, and files denied ones separately as a record. With `stack/openshell`, supervisor containers also hold it. Workload containers, where the agent runs, never do. Any holder has the last word on a sandbox's policy until that session's next `verify-sandbox`, the command that proves the sandbox's live policy.

**5. Keep the Docker socket to the gateway and the operator.** It grants everything on the host and never reaches a sandbox.